**Mining a finished run for new detectors**

A completed Medicare/Medicaid claims screening can be examined for ideas about what to check next: new detector candidates, and checks specific to the payer that would run during the Adjudicate stage. Guidance for doing this lives in `PROPOSE-DETECTORS.md`. The fraud-detection skill in Anthropic's anthropics/healthcare GitHub repository refers to that file in its final step, titled "Close the loop", which a run may skip because the skill marks it optional.